**Testing a connector just applied to a Claude Tag channel**

Once an admin has applied a connector (Claude's link to an outside service) to a Slack channel in Claude Tag, there are two valid ways to try it. Start a new thread, or stay in the existing thread and name the service in the request, since a thread that began earlier hasn't been told about the addition. For a direct confirmation, have Claude list its access from a fresh thread and look for the service in the reply. The message to send is `@Claude what can you access from this channel?`.